`onUserJoin` and `onUserVideoStatusChanged` are two callbacks of the Zoom Video SDK for Windows whose first parameters differ, as shown in the Zoom plugin's video-rendering example in Anthropic's `knowledge-work-plugins` repository. The first receives an `IZoomVideoSDKUserHelper*`, and the second receives an `IZoomVideoSDKVideoHelper*`. Both also take the same second parameter, a user list of type `IVideoSDKVector<IZoomVideoSDKUser*>*`. The example overrides them with these signatures (bodies omitted):

```cpp
void onUserJoin(IZoomVideoSDKUserHelper* helper,
                IVideoSDKVector<IZoomVideoSDKUser*>* userList) override

void onUserVideoStatusChanged(IZoomVideoSDKVideoHelper* helper,
                               IVideoSDKVector<IZoomVideoSDKUser*>* userList) override
```